The agent behind a recipe-scaling app only does arithmetic in a shell, so its developer is cutting the sandboxes off from the internet. She wonders why the settings ask for a numeric address when the server already has a name.

In self-hosted Claude Managed Agents on Kubernetes, sandboxes are the pods where an agent's shell and file tools run. With `egress.mode: closed`, a sandbox has no DNS, so `cma-values.yaml` has to supply the server's IP address. Once the server is installed, this command prints it:

```bash
kubectl -n cma-server get svc cma-server -o jsonpath='{.spec.clusterIP}'
```

The result goes in the `address` value under `egress.closed.hosts`. One exception applies: when the server values file has `earlierNames: true`, the Service is called `cma-onprem`. That name then belongs both in the command above and in the `name` value of the `closed.hosts` entry.